`agent.tool_use`, `agent.mcp_tool_use` and `agent.custom_tool_use` are the three Claude Managed Agents event types that a confirmation can refer to. A confirmation is a `user.tool_confirmation` event, sent by your client to allow or deny a call that awaits approval, and it names the triggering event by its `sevt_...` ID. One `events` request may hold several confirmations, each with its own result:

```json
{ "type": "user.tool_confirmation", "tool_use_id": "sevt_abc123", "result": "allow" }
{ "type": "user.tool_confirmation", "tool_use_id": "sevt_def456", "result": "deny", "deny_message": "Read .env.example instead" }
```